You.com's Richard Socher and Bryan McCann recognized early in their careers that large language models (LLMs) could re-imagine online search, where billions of questions were being asked daily. McCann, You.com's CTO, explained in Anthropic's customer story: "We were looking at the search box as the starting place people go whenever they need something, want something, or want to do something. We saw a huge opportunity for impact if AI could better understand their search motivation."